**Which skills come with the Greenhouse plugin in the Claude marketplace?**

Six skills appear under "What's included" on the Greenhouse plugin's listing: `brand`, `candidate-debrief`, `candidate-status`, `configure`, `daily-brief` and `interview-week`. The `brand` skill gives visuals the Greenhouse look, and `candidate-debrief` compiles an evidence brief for one candidate. Use `candidate-status` to locate a candidate across Greenhouse applications, and `configure` to set up the plugin. A recruiter's morning brief comes from `daily-brief`, while `interview-week` shows the next 7 days of interviews.